**Q: I was trimming the requirements in riv2025-long-horizon-coding-agent-demo and saw two OpenTelemetry packages. My guess is that logging to CloudWatch depends on one of them. True?**

True. In Anthropic's riv2025-long-horizon-coding-agent-demo repository, `aws-opentelemetry-distro` (>=0.13.0) is required for `logger.info()` output to appear in CloudWatch. It is ADOT, the AWS Distro for OpenTelemetry, and it handles CloudWatch log delivery for the agent harness. The second package, `opentelemetry-api` (>=1.20.0), does a different job: it handles session ID trace propagation. The repository's ONBOARDING.md guide lists both among the project's critical third-party dependencies.